Ten minutes before a leadership meeting, Tomás needs figures on how his design agency's developers use Claude Code. He is the Primary Owner of the agency's Team plan and has heard that a dashboard exists, but he has never opened it and doesn't know where it lives.

The dashboard is Claude Code usage analytics, and Team and Enterprise plans reach it the same way:

1. Log in to an Owner or Primary Owner account.
2. Click your initials or name in the lower left corner.
3. Go to Analytics > Claude Code, at claude.ai/analytics/claude-code.
4. Select the "Usage" tab or the "Value" tab.

Tomás picks "Usage" for activity figures such as accepted lines of code. If the meeting turns to money, "Value" summarizes usage and cost data to show what Claude Code is returning to the organization.